`POST /v1/memory_stores` is the CreateMemoryStore endpoint of Claude Managed Agents (beta). It makes a new memory store, which is workspace-scoped memory that survives across sessions, and it accepts three fields: `name`, `description` and `metadata`. The request carries the memory beta header, which the SDK sets automatically for `client.beta.memory_stores.*` calls.

```http
POST /v1/memory_stores
anthropic-version: 2026-10-21
anthropic-beta: agent-memory-2026-07-22
x-api-key: <key>

{"name": "project-notes", "description": "Notes kept between sessions"}
```

Adding `managed-agents-2026-04-01` as a second beta header on this request returns a 400.